A newly installed connection for @Claude (Claude in Slack) takes effect on the next new session, according to the `config-guide` skill of the claude-tag-troubleshoot plugin. A connection is an authenticated link to an external service. Slack threads that already exist keep the configuration they were started with, so they do not pick up the addition. Using the new connection requires starting a fresh thread.